**1.5 per day versus 0.43 per day**

Twelve units spread over 28 days works out to 0.43 per day and looks like a slow mover needing no reorder. If the shelf was empty for 20 of those days, the same 12 units sold in only 8 days, a rate of 1.5 per day. The 20 empty days are "suppressed demand, not slow sales." This illustrative case comes from the inventory-planner skill in Anthropic's small-business plugin, which directs Claude to count only in-stock days and to plan on the higher figure.